Claude pulls figures from several documents at once when it builds a proposal deck from Google Drive files. A pricing line or a case study statistic can therefore come from an older version of a file. Before the deck goes to the client, the user should verify the pricing slide and any quoted results, such as a 34% improvement in appointment adherence, against the source documents in Drive.